After an acquisition, Sofia maintains audit queries for two business units. One signs in with Claude.ai accounts, the other uses Amazon Bedrock, and she expects to write the turn-by-turn report twice.

One version is enough. With Office agents sending spans (trace records) to a custom OpenTelemetry collector, a direct provider deployment (Amazon Bedrock, Google Vertex AI, or a gateway) differs in attribution: spans have no `user.email` or `user.account_uuid`, so the session is matched to a user through identity provider logs. After that, per-turn reconstruction is identical to Claude.ai deployments.

Sofia orders the `agent.query` spans by timestamp, each being one user turn, and reads:

- `user.message`: the prompt
- `tool.input`: what was attempted
- `tool.output`: the result
- `tool.accept_decision`: `manual`, `auto_accept`, or `deferred`

The tool attributes sit on `agent.tool_execution` spans, and `tool.input` and `tool.output` hold the first 4000 characters.